**How an upgraded MCP server assembles old and new answers**

After a tool implementation changes mid-request, the information the new version needs arrives from two places. An answer given earlier, such as "github_login", comes back inside the server's own state string, which the client echoes. The newly requested answer, such as "microsoft_login", arrives among the input responses on the client's third tool call. Together they let the server finish and send a complete response. An answer the new version stopped using, such as "google_login", has no bearing. The echoed string is `requestState`, and this sequence is the rolling-upgrade workflow in Model Context Protocol proposal SEP-2322 (created 2026-02-03, Final).